**`axt-verify` and refused, mismatched or missing inclusion proofs**

`axt-verify` checks Anthropic's Access Transparency transparency log (beta) using inclusion proofs, which show that an event is committed at its log index. The tool exits with status `1` if the proof for an event the Activity Feed served is refused with `400`, `401`, or `403`, or comes back for a different `leaf_index` than requested. Its `events FILE` command, which verifies events you already hold, also exits `1` when the latest checkpoint already covered an event's index at the start of the check and no proof is served before the wait runs out.